A hobbyist turned solo founder sells a tool that transcribes old family letters for genealogists using the Claude API. She wants to know which savings are worth chasing, but she has an individual account, and individual accounts have no credential for the Usage and Cost Analytics API, the reports that break down tokens and dollars.

Her request-building code can stand in for those reports. Which cost levers pay depends on the workload's shape, and the code shows that shape: prompt size, tools, loop depth, images, output settings. The same substitution applies to traffic on a cloud platform that the reports do not cover.

If she later gains report access, the code review stays useful as a supplement. The reports measure the real cache hit rate and the input/output balance, while structural facts, such as a manual inlined into every request, appear in no usage report.